**Extension negotiation for MCP authorization extensions**

Extension negotiation is the standard Model Context Protocol (MCP) mechanism through which clients and servers state which extensions they support, and both OAuth Client Credentials and Enterprise-Managed Authorization use it. A client declares support in the `extensions` field of `io.modelcontextprotocol/clientCapabilities`, which it sends in the `_meta` of each request. A server advertises its support in the capabilities returned by `server/discover`.